**Adding a forgotten category the next morning**

A developer at a code-review tool company submitted findings on flagged messages with one category, then noticed that the reviewer had confirmed two. He reran the script with both and got a 400 error with `error.details.error_code` set to `case_closed`.

That code comes from the Safety Cases API, which is in beta and part of the Compliance API on Claude Platform. It means that a different valid response was sent to a Safety Case, Anthropic's notice of flagged messages, that is already closed. His first submission closed it, and a response can't be changed afterward.

Anthropic counts only the first response, whether it arrived through the API or as a file, so a teammate's earlier file would produce the same error. Retrying the new payload won't help. Only an exact repeat of the counted response returns 200, and that repeat changes nothing.